# Troubleshooting Forks in Claude Code

In Claude Code, a fork is a subagent that starts from the entire conversation so far, and fork mode is the setting under which Claude may start forks unprompted. The three symptoms below all trace back to how forks are designed.

## Claude doesn't wait for a subagent

**Cause:** Fork mode is on. In interactive terminal, VS Code, and desktop sessions on your machine, fork mode prevents Claude from waiting for any subagent except `web-fetch`.

**Fix:** Switch fork mode off by giving `CLAUDE_CODE_FORK_SUBAGENT` the value `0`, following Claude Code's steps for letting Claude wait for a subagent. Claude then no longer starts forks on its own.

## A fork's edits showed up in my checkout

**Cause:** The fork was started without worktree isolation.

**Fix:** When Claude spawns a fork through the Agent tool, it has the option of passing this parameter:

```text
isolation: "worktree"
```

With it, the fork writes its file edits to a separate git worktree rather than to your checkout. Claude can pass the parameter, but it isn't automatic for every fork, so say that you want worktree isolation when you ask Claude to fork work that changes files.

## A fork won't split its task into more forks

**Cause:** This is a fixed limit. Forks go one level deep, and a fork has no ability to spawn another fork.

**Fix:** Divide the work from the main conversation and start each fork there.